**The `cmek` object in a data controls update response**

`cmek` is the part of the Update Google-Managed Project Data Controls response (a beta Claude API endpoint) that reports a Google Cloud project's customer-managed encryption key control. In Anthropic's sample 200 response it has a `type`, shown as `"disabled"`, and a `retired_keys` array. Each entry in that array holds `expires_at`, `external_key_id` (an External Key ID starting with `ekey_`) and `region`.

```json
"cmek": {
  "retired_keys": [
    {
      "expires_at": "2019-12-27T18:11:19.117Z",
      "external_key_id": "ekey_01SDCCSbTxrXDpWc1phhtcfK",
      "region": "us"
    }
  ],
  "type": "disabled"
}
```